The plant data behind a gardening advice app hasn't been edited in weeks, but the Python service that sends it to Claude reuses its cached prompt only some of the time. The code builds its reference text like this:

```python
text = json.dumps(plant_data)
for tag in tag_set:
    text += tag
```

Both steps are silent invalidators of Claude API prompt caching. The cache key comes from the exact bytes of the rendered prompt, so the same information in a different order counts as a different prefix. Calling `json.dumps(d)` without `sort_keys=True`, or iterating over a `set`, is non-deterministic serialization, and the bytes can differ between requests. Making the output deterministic solves it:

```python
text = json.dumps(plant_data, sort_keys=True)
for tag in sorted(tag_set):
    text += tag
```